**Claude Code printed `Using standard speed on Opus 5.5 · fast mode wasn't available`. Is my session broken?**

The session still works; it has fallen back to standard speed. Fast mode is the higher-cost, lower-latency configuration controlled by `/fast`, and this terminal message appears on both Google Cloud providers: Agent Platform and Claude Models on Google Cloud (Anthropic managed). Its general form is `Using standard speed on <model> · fast mode wasn't available`, with your own model's name filled in.

On Agent Platform, an interactive session shows it as one of the possible messages after the provider refuses fast mode. To make another attempt on either provider, run this in the session:

```
/fast on
```